Hours of generated lesson audio scripts sit in one sandbox of a guitar-teaching app, and the session began after the backup that the team is restoring. The app runs self-hosted Claude Managed Agents on Kubernetes, so those `/workspace` files will be deleted permanently once the sandboxes start.

Running `tar` in the sandbox's `worker` container streams the directory into a local archive. Set `$SANDBOX` to the name in the `SANDBOX` column of the sandbox listing (`NAME` on Google Kubernetes Engine), and use the environment's namespace after `-n`:

```bash
SANDBOX=<sandbox-name>
kubectl -n cma exec "$SANDBOX" -c worker -- tar -C /workspace -cf - . > "$SANDBOX.tar"
```

If `kubectl` finds no pod, the files have to be copied through a temporary pod instead. Check the result with `tar -tf`. An agent wrote the contents, so unpack them in an empty directory and never run `git` there.